**Q: Security hasn't signed off yet, but we'd love to let ten people try the combined chat and Cowork. How do we limit it to them on Claude Enterprise?**

Use roles, and do this only where your security team can accept the risk of piloting during the review.

1. Move everyone outside the pilot, except Owners and Admins, to a custom role that keeps their current access but doesn't include **Chat and Cowork unified**.
2. Give **Chat and Cowork unified** to the pilot role.
3. Turn it on in Organization settings > Capabilities.

Brief your helpdesk before the pilot begins. Choose the group with care, because pilot members who are removed later keep their moved chats as read-only. Use the pilot's feedback to adjust settings and starter prompts.